**C# dev here. What has to come out of the request before I flip the model ID to `claude-opus-5-6`? We tune randomness and seed the start of the reply.**

Both habits have to go. Strip the three sampling parameters, `temperature`, `top_p` and `top_k`, from your Messages API request. Then look at the last entry of `Messages` (the C# and Go name for `messages`). If it's an assistant turn that you wrote to seed the reply, known as a prefill, remove it.

Claude Opus 5.6 can answer either one with a 400 error, so fixing only the sampling parameters still leaves a request that can fail. These two rules hold regardless of which model the code ran on before.